A site reliability engineer is drawing up a map of which outside services each stored secret gets sent to. The Anthropic Terraform provider (public beta) exposes this through the `anthropic_beta_vault_credentials` data source, which lists a vault's credentials in `items`. The place to look is `items.auth.environment_variable.networking`, which describes the outbound hosts on which the secret value is substituted. It has two nested, read-only attributes. The first, `limited`, contains `allowed_hosts`, a List of String giving the destination hosts of the outbound requests that the credential's secret is substituted into. The second, `unrestricted`, has no attributes of its own, so there is no host list to read inside it. For his map, he takes the host names from `limited.allowed_hosts`.